Per-request values are inputs to a Claude API prompt that change on every call, such as timestamps, UUIDs and random IDs. For prompt caching, they should be eliminated or moved to the very end of the prompt. The cache matches on the exact bytes of a prefix, so a value of this kind invalidates everything positioned after it each time it changes.